After months of filing issues and pull requests for the Model Context Protocol (MCP), a freelance developer wants to take on more responsibility. He does not know who would put his name forward, whether he needs backers, or how long a decision takes.

Those answers are in the Advancement Process of the MCP Contributor Ladder. The Contributor Ladder is the canonical definition of every role in the project, and its Advancement Process sets out, for each role, the nomination process, the sponsorship requirements, the review timeline and the inactivity criteria.

He looks up the role he is aiming for, such as Maintainer, and checks how nomination works, what sponsorship it requires and how long review runs. The inactivity criteria tell him how the project treats a role holder who stops being active.